**Our SOC lead wants security control attestations to show up in our log platform automatically. Is there a feed for that, and which credential does the job need?**

There is. The Compliance API Activity Feed carries Security posture activities, which record attestations (a person's recorded statement about a security control) being made or changed. A job reads the feed on a schedule and sends each activity to your security information and event management (SIEM) system as an event.

With the Compliance API enabled, authenticate the job with a Compliance Access Key. The key must cover the organization whose activities you want, and it needs one of two scopes: `read:compliance_activities` or `read:org_audit`. Confirm too that your organization is one of those that have Security posture activities.